**Q: I wrote my computer toolset subclass. Now what? Do I still need my own while loop to keep sending results back to Claude?**

The SDK can run the loop for you. Create an instance of your subclass and pass it in `tools`, along with the prompt that describes the task. Tool Runner, an SDK helper, then runs the computer use loop until Claude replies without a tool call. During that loop, Claude requests actions, your methods carry them out on the desktop, and the results go back to Claude. The computer toolset class is in beta in the Anthropic Python and TypeScript SDKs, and in Python it needs SDK version 1.12.0 or later.